**One second, 500 ms and 5 seconds**

Every 5 seconds is how often token counts now refresh for background agents whose transcript isn't open, a CPU saving that applies once more than 20 subagents are running. Up to 500 ms was the wait removed from the first turn of new Claude Desktop sessions, which had been spent on local MCP servers whose tools load on demand. About a second was cut from the first Bash command of a session on Windows. All three figures come from Claude Code 2.1.326.